The deploy pipeline of an online grocery chatbot logs in with an `org:admin` access token tied to the team's "staging" workspace. Each call it makes to list or change the URLs that receive Anthropic's organization events is refused, even the read-only ones.

Those URLs are organization webhook endpoints, a beta feature on the Claude API. Three kinds of credential can manage them: an Admin API key, an access token with the `org:admin` scope, or a personal or service account key scoped to the organization.

The pipeline hit the one full exclusion. An `org:admin` token scoped to a workspace other than the organization's default workspace can't make any endpoint management request. An Admin API key can make all of them, so switching to one fixes the pipeline. With any other `org:admin` token, a personal key, or a service account key, the account's organization role sets what is allowed.